Pinch gestures in a visionOS app map to ordinary mouse actions when you test on an Apple Vision Pro simulator in Claude Code Desktop. To pinch and hold, click and keep holding; to pinch and drag, drag. A single click on the screen taps, the keyboard enters text, and Home View opens when you click **Home** below the screen. A two-handed zoom is tested differently, by asking Claude to zoom. These inputs belong to the iOS Simulator pane, a macOS public beta that handles Apple Vision Pro from Claude Desktop v18.35363.0 onward.